`stop_reason: "refusal"` marks a Claude Haiku 5.5 response that the model's safety classifiers have ended. Applications calling this model on the Claude API should expect the value among the possible stop reasons. Claude Haiku 5.5 has no server-side fallback, so the server does not supply an alternative when a refusal occurs, and the calling code has to decide what happens next.